`computer_20250124`, the computer use tool version that the Claude API gained on February 24, 2025, brought new command options. Three of them were mouse commands: `left_mouse_down`, `left_mouse_up` and `triple_click`. The additions also included `scroll`, `hold_key` and `wait`. The tool could be used only with a beta header, and the required value was `computer-use-2025-01-24`.